A "zero-hallucination foundation" for any quantitative financial analysis in Claude is what one connector on the Claude marketplace claims to provide. That wording comes from the listing for Daloopa. On the same page, the claim follows a description of fundamental data taken from SEC filings, investor presentations and other public financial documents, with each data point linked to the document it was taken from.